Developers who call the Claude API without an SDK have to write their own retry logic, including backoff and a limit on the number of retries. The SDKs show the pattern: absent any instruction from the response, they use exponential backoff that runs from 0.5 seconds up to 8 seconds. When the response names a waiting time, they wait that long instead. The waiting time comes in the `retry-after` header, and custom code should follow it along with `x-should-retry`, which says whether to retry at all.